To compare as many models as possible on a web or desktop task, count what the broadest platforms allow: three Mythos versions (5.2, 5.1, 5), three Fable versions (5.2, 5.1, 5), three Sonnet versions (5.6, 5.5, 5), four Opus versions (5.6, 5.5, 5, 4.8) and Claude Haiku 5.5. All 14 Claude models are on Microsoft Foundry (hosted on Anthropic), on both the Anthropic managed and Google managed forms of Claude Models on Google Cloud, and on the Claude API. No platform goes further for the browser and computer use toolsets, which are in beta in the Python and TypeScript SDKs.